**Weekly series in the Zoom REST API: which fields set the days and the number of sessions?**

They go in the `recurrence` object of the meeting, which describes the repeat schedule. The meeting lifecycle example in the Zoom plugin's rest-api skill, part of Anthropic's knowledge-work-plugins repository, uses four fields for a weekly series:

```javascript
recurrence: {
  type: 2,  // Weekly
  repeat_interval: 1,
  weekly_days: '1,3,5',
  end_times: 20  // 20 occurrences
}
```

Setting `type` to `2` makes the schedule weekly, and the example sets `repeat_interval` to `1`. The days are given in `weekly_days` as a single comma-separated string of day numbers, here `'1,3,5'`. The number of occurrences is `end_times`, which is 20 in the sample. This object sits inside a meeting whose own `type` is `8`, recurring with a fixed time.